**The `tab_id` input of `read_network` and `screenshot`**

`tab_id` is the only input accepted by two browser toolset tools in the Claude Messages API: `read_network`, which lists recorded network requests, and `screenshot`, which captures the viewport. The field is optional and typed as a string or null. It names the tab that the tool acts on, and when it is omitted the tool uses the active tab.

```
BrowserReadNetworkInput
  tab_id: optional string or null

BrowserScreenshotInput
  tab_id: optional string or null
```